**Plugin MCP servers after `/cd`**

*I jump between two repos in one Claude Code session with `/cd`, and each repo's settings enable different plugins. Do the first repo's plugin servers just stay connected until I restart?*

Not on Claude Code v2.1.246 or later. When you move the session to another directory with `/cd` on those versions, Claude Code adjusts the plugin-provided MCP (Model Context Protocol) servers to the new location. It connects the servers of plugins that the new directory's settings enable, and it disconnects the servers of plugins that are no longer enabled.

One group is left out: Claude Code skips plugins that need an install. If the second repo enables a plugin that still has to be installed, the move won't connect that plugin's servers.